**My script printed `Claude stopped early: max_tokens` and quit. Bug?**

That's intended behavior in the Python program from Anthropic's async tool loop tutorial for the Claude Messages API. The loop, which runs slow tools in the background, carries on after only two stop reasons, `tool_use` and `end_turn`. Anything else triggers this check:

```python
if response.stop_reason not in ("tool_use", "end_turn"):
    print(f"Claude stopped early: {response.stop_reason}")
    return
```

The `return` comes before any history is stored, so the response that stopped early never enters `messages`. `max_tokens` is one example of such a reason. The tutorial's request to `claude-opus-5-6` sets `max_tokens=1024`, and when you see this particular message, the fix is to raise that value in the loop.